Attaching a Claude Tag bundle to a group of Slack channels matched by name is restricted to an Owner in the Claude organization. Other placement decisions are open to more people. Choosing whether a bundle of access applies across all of Slack, in one workspace, or in a specific channel can be done by an Owner or by someone with the Claude Tag admin role.